# One token refresh, followed from the back end to the agent

This walkthrough traces a single refresh under Linked billing (Claude Platform OAuth, beta), where an agent calls the Claude API with a customer's OAuth access token that the Anthropic SDK reads from a credentials file in the agent's sandbox.

**Moment 1: the request is assembled.** The back end reads the client assertion (the JWT that authenticates the app) from its file, as it must for every refresh. The body omits `scope`, which a refresh must never send.

```python
request = {
    "grant_type": "refresh_token",
    "refresh_token": tokens.refresh_token,
    "client_id": CLIENT_ID,
    "client_assertion_type": "urn:ietf:params:oauth:client-assertion-type:jwt-bearer",
    "client_assertion": Path(os.environ["CLIENT_ASSERTION_FILE"]).read_text().strip(),
}
issued_at = int(time.time())
```

**Moment 2: the request is sent.** It goes to `https://auth.claude.com/v1/oauth/token`. The `issued_at` value is captured just before sending, because both expiry times count from the send.

**Moment 3: the tokens are stored.** The access token expires at `issued_at + body["expires_in"]`, and the refresh token at `issued_at + body["refresh_token_expires_in"]`, where `body` is the parsed response.

**Moment 4: the earlier token stops working.** Within a few minutes of the refresh, a request with the earlier access token gets a `401`. The client can then reread the credentials file and send the request with the new token. The TypeScript and C# SDKs, used on their own, fail that one request. Sending it once more works, since the next request uses the new token.

**Moment 5: expiry approaches.** The SDK has a second trigger for rereading the file. It reads again in the last 2 minutes before the file's `expires_at`, or in the last 30 seconds in the Java SDK.